**Q: We ship a streaming text chat and a phone-style voice mode, both on the Claude API. Same latency metric for both?**

Nearly. For a chat that streams and for a voice turn alike, the wait that usually matters is time to first visible output: how long until something appears, after any thinking. They differ in what stops the clock. In the general definition, the first text or the first tool call counts, and that works for your streaming chat. For voice, only the first text counts, because a tool call isn't speech. So if Claude opens a voice turn by calling a lookup tool, keep the timer running until the first text arrives.